**The "previous_" fields on `mcp_server_managed_auth_updated`**

"previous_" marks the before-state on the `mcp_server_managed_auth_updated` activity in the Claude Compliance API feed (`GET /v1/compliance/activities`), which logs changes to an MCP server's enterprise managed authorization (auto-connect). The prefixed fields are:

- `previous_allowed_scopes`
- `previous_authorization_server_issuer`
- `previous_built_in_roles_included`
- `previous_individual_auth_enabled`
- `previous_managed_auth_enabled`
- `previous_partner_tenant_id`

They are null when the server had no managed authorization settings before, which always holds for a newly added server. Fields lacking the prefix describe the settings after the change and are null when no such settings remain.